**Which prices a session budget uses when you host the server**

On a self-hosted Claude Managed Agents server, a session budget is measured against the prices configured on that server. If you leave them alone, those prices are Anthropic's list prices as they stood at the release you run. Two cases call for setting your own prices: when running time should count toward the budget, and when the budget applies to a model ID of your own. A budget's amount is expressed in cents, so "500" means $5.